# Pairing session: permissions for a provisioning script

Two engineers are listing the IAM actions for a script that runs against Claude Platform on AWS. It creates a workspace with an already registered customer-managed encryption key (CMEK), then creates a user profile and its enrollment URL. The Claude Platform actions use the prefix `aws-external-anthropic`.

**Priya:** The script first checks what exists with `GET /v1/organizations/workspaces`. That is `ListWorkspaces`, which is account-scoped. Creating one is `POST` on the same path, so we add `CreateWorkspace`.

**Tomas:** It reads the workspace back afterward.

**Priya:** Then we need `GetWorkspace` for `GET /v1/organizations/workspaces/{id}`. A `POST` to that path would be `UpdateWorkspace`, and `POST /v1/organizations/workspaces/{id}/archive` would be `ArchiveWorkspace`. The script does neither.

**Tomas:** Which key action attaches the CMEK?

**Priya:** None of them does. Attaching counts as a workspace operation, so `CreateWorkspace` or `UpdateWorkspace` authorizes it. The role doing the attaching also needs `kms:DescribeKey`, `kms:Encrypt`, and `kms:Decrypt` on that key.

**Tomas:** For the profile step I have `CreateUserProfile` on `POST /v1/user_profiles` and `CreateUserProfileEnrollmentUrl` on `POST /v1/user_profiles/{id}/enrollment_url`. I planned to scope them to the new workspace's ARN.

**Priya:** That statement would not grant them. User profile actions are account-scoped like `ListWorkspaces`, so they need `Resource: "*"`. The same applies if we later add `ListUserProfiles` for `GET /v1/user_profiles`, or `GetUserProfile`, `UpdateUserProfile`, and `DeleteUserProfile` for `GET`, `POST`, and `DELETE` on `/v1/user_profiles/{id}`.